**A tool looks enabled on the phone but Claude won't use it**

On iOS or Android, an Enterprise member may see a connector tool that appears active in settings even though it has been blocked for them. The settings screen can lag behind until interface updates ship, yet the restriction is already in force: Claude isn't shown the tool, and attempts to call it are refused. What's at work is Claude Mobile's enforcement of connector permissions, which custom roles set for members on the "Custom" role.